`JWT_ISSUER`, in a LiteLLM `config.yaml` for Claude Desktop gateway single sign-on, must match the `iss` claim of the token that the gateway receives. By default Claude Desktop sends an ID token, and that token's `iss` is the **Issuer URL** entered in the app. For Microsoft Entra ID, the setting looks like this, with the Directory (tenant) ID in place of the placeholder:

```yaml
environment_variables:
  JWT_ISSUER: https://login.microsoftonline.com/YOUR_TENANT_ID/v2.0
```